Requests on Claude Platform and Claude Platform on AWS aren't blocked when the only failure is in the storage that receives readable prompt and response copies (Transcripts) and Safety Cases. The effect is a gap in delivery, since neither arrives in that storage for as long as Anthropic's writes fail. In Enterprise Frontier Safeguards, a beta feature, this outcome is shared by two data categories: Transcripts and Safety Correspondence, which comprises Safety Cases, Safety Notices, and Safety Case Responses.